# Worked Example: From One Sentence to a Report Spec

The report-builder skill in Anthropic's Small Business plugin instructs Claude to convert an owner's loose request into a spec, a structured definition in the format of `reference/report_spec.md`. Suppose the owner writes: "every Monday, sales by location versus last year, AR aging, and labor percent." (AR aging sorts unpaid customer invoices by age.)

**Sorting the sentence into the five fields**

| Field | What it holds | What this request supplies |
|---|---|---|
| Metrics | Each one named, with formula and source | Sales, AR aging, labor percent |
| Grouping | Location, product, customer, channel, rep | Location, for sales |
| Comparison | Prior period, last year, target | Last year, for sales |
| Period | The window each run covers | Not stated |
| Cadence | One-off, weekly, monthly, quarterly | Weekly, from "every Monday" |

**Inferring first.** The skill tells Claude to infer what it reasonably can. The phrase about sales by location already gives a metric, a grouping and a comparison, so none of those should be asked about.

**Asking once, in a batch.** Only the genuinely ambiguous points become questions, and they go out together instead of one at a time. Here they are the two that the skill says are worth asking almost every time:

1. Does each run cover a calendar month, the trailing 30 days, or month-to-date?
2. Is "labor percent" measured against revenue or against total costs?

A wrong guess on either yields a report that "looks right and is quietly wrong," which the skill calls worse than asking.

**Confirming.** With the answers in hand, Claude shows the resolved spec in a compact block and asks for a single confirmation. If the owner corrects a field, Claude applies the change and builds, with no second confirmation.